# Request limits in Claude Managed Agents

Claude Managed Agents, a beta feature used with the beta header `managed-agents-2026-04-01`, caps how many requests its endpoints accept per minute. The cap is applied to the organization. Endpoints fall into two groups, and each group has its own number.

| Group | Typical calls | Requests per minute, per organization |
| --- | --- | --- |
| Create endpoints | Creating agents, sessions, environments | 300 |
| Read endpoints | Retrieve, list, stream | 1,200 |

The create group covers calls that bring a new resource into existence. A request that makes a new agent, a new session or a new environment belongs here, under the limit of 300 per minute.

The read group covers calls that fetch what already exists, such as retrieving one resource or listing several. Streaming is classed with them, so a stream request is a read operation for rate-limiting purposes. Reads get four times the room of creates, at 1,200 requests per minute.

These two figures are not the only constraints on an organization. Its spend limits remain in force, and so do the rate limits of its usage tier. A workload can therefore sit well inside 300 creates and 1,200 reads per minute and still be bounded by one of those organization-level limits. Capacity planning for Managed Agents needs all three inputs: the create rate, the read rate, and the organization's spend and tier limits.